The ZDR status of Claude Managed Agents self-hosted sandboxes has a defined scope of three endpoints. ZDR stands for zero data retention, and the status for this beta feature, which executes an agent's tools on infrastructure you control, is "Not eligible", except for self-hosted Managed Agents under Legacy ZDR. The endpoints it applies to are:

```text
/v1/agents
/v1/sessions
/v1/environments
```